**`thread_already_continued` and `thread_continue_in_flight` after a dropped stream**

These two error codes can answer a retried continue request on a message thread (Claude API beta, `message-threads-2026-08-12`). When a continue request's stream drops before `message_stop`, the first step is to send the identical request again. The API can reject that retry, because the server may still have been generating the response, or may have saved it, when the connection broke. On either code, replay the full conversation in a new create request; replaying your exact copy is safe. The SDK thread helper does not retry the continue request after a dropped stream.